An attachment on a Claude for Manufacturing command-center page is a reference, not an upload. When the plugin says a page "attaches the NCR" (the nonconformance write-up), it means the page carries the NCR's identifier and enough of its content to be useful, so that a reader can find the full record. Nothing is uploaded anywhere.